The moment a wedding planner taps "approve", a catering app fires its order function, before the server has acknowledged the decision. The developer wants the right trigger for that function.

For a Claude Managed Agents session with async tools (created with `async_tools={"type": "enabled"}`), a custom tool call that needed approval starts when the server echoes the confirmation on the event stream. The Python client parks each `agent.custom_tool_use` event whose `evaluated_permission` is `ask` in a dictionary named `asked`, keyed by event ID. When the `user.tool_confirmation` event comes back, the client starts the call only if `result` is `"allow"` and the call has no result yet. Below, `closed` holds the IDs of calls that have a result, and `run` executes the tool.

```python
if event.type == "agent.custom_tool_use" and event.evaluated_permission == "ask":
    asked[event.id] = event
elif event.type == "user.tool_confirmation":
    call = asked.pop(event.tool_use_id, None)
    if call and event.result == "allow" and call.id not in closed:
        threading.Thread(target=run, args=(call,)).start()
```